A board-game publisher connected Claude to its rules database back in the preview days, and after a break-in its engineer wants to redeploy from the same folder of settings. Whether that's allowed depends on a banner. If the page of the MCP tunnel in Claude Enterprise said "This is a beta tunnel," its files aren't reused after a compromise.

The reason differs by deployment method:

- **Helm:** Start from a new `values.yaml`. Chart 3 refuses the values and images of chart 2, the chart of the research preview.
- **Docker Compose:** Use a new directory. The old `.env` can hold the old token or key.

With new files in place, follow the Helm setup or the Docker Compose setup for the new tunnel, use new tokens and a new certificate authority (CA), and add the connectors again.